Direction is the reason a firewall can stay closed to incoming traffic while Claude uses a private Model Context Protocol (MCP) server. If the connections originate within your network, there is no inbound rule to write. MCP tunnels are built this way: the connections start on the inside and give Claude its path to the server. You can use them with Claude Enterprise or, as a research preview that requires requesting access, with Claude Platform.